The Teams message tools of Claude's Microsoft 365 connector, which send a chat message or post or reply in a channel, ask first by default on Free, Pro, Max, and Ultra plans. This default holds outside "Automatically approve" mode. A user on one of these plans can choose Always allow for the tools, in the same way as for any other tool.